A business analyst has just received a new laptop and added an automation-building plugin to Claude. She wants it to work against her company's real Automation Anywhere environment and asks what details she must gather first.

The plugin is Automation Anywhere Code, from the Claude marketplace, and its "onboarding" skill answers her question. It is a guided setup that connects the plugin's "build" skill to a real Automation Anywhere Control Room tenant. The connection matters because "build" creates solutions directly in Control Room through its API.

She needs three items: the Control Room URL, her username and an API key. The skill collects these and validates them. The setup is one-time-per-machine, so she goes through it once on the new laptop, and a different machine would need its own run of the "onboarding" skill.